**I'm building a chat window on Managed Agents through Amazon Bedrock, and replies appear all at once, which feels slow. Can I get something while the agent is still writing?**

Yes. The Stream Events endpoint in the beta Claude API takes an optional query parameter, `event_deltas[]`. With it set, the connection also receives streaming deltas, the `event_start` and `event_delta` previews, while an event is being produced and before the event itself arrives.

Two values are accepted, `agent.message` and `agent.thinking`. Repeat the parameter to ask for both:

```http
GET /anthropic/v1/sessions/{session_id}/events/stream?event_deltas[]=agent.message&event_deltas[]=agent.thinking
```

Only the types you request are previewed. Deltas are best-effort, so take the complete content from the final event when it is produced.